**Comparing the four severity levels in vendor-agreement-review**

Anthropic's commercial-legal plugin (GitHub repository anthropics/claude-for-legal) includes a skill, vendor-agreement-review, that grades each contract term departing from the team's playbook. The playbook lists standard positions, fallbacks the team has accepted before, and terms it never accepts. The four levels differ in where the term falls against those positions and in how much negotiating effort it deserves.

| Level | Where the term sits | What to do |
|---|---|---|
| 🔴 Critical | On the "never accept" list, or a deal-breaker | Don't sign without fixing it |
| 🟠 High | Outside the stated fallback range | Push strongly; escalate if they won't move |
| 🟡 Medium | Inside the fallback range, short of the standard position | Push in the first round; accept if it's the last open item |
| 🟢 Low | Explicitly tolerated by the playbook, or purely stylistic | Note it; don't spend capital |

The fallback range separates High from Medium. A term beyond the range calls for escalation when the vendor refuses, while a term within it can be conceded once nothing else remains open.

Those four labels are the values of the legal-risk rating. Each deviation also receives a second, separate rating for business friction, which uses the same colors with different meanings: 🔴 Blocks deals, 🟠 Slows deals, 🟡 Confuses customers and 🟢 Invisible.

The yardstick for severity is always the file at `~/.claude/plugins/config/claude-for-legal/commercial-legal/CLAUDE.md`. Some terms will not correspond neatly to any position recorded there. In that case Claude is instructed to ask the user which bucket applies and to offer to write the answer into the file.